**Restricting the built-in browser in Claude Desktop chat and Cowork**

Claude Desktop's built-in browser can be restricted in chat and in local, full VM sandbox and remote Cowork sessions. This holds even where Claude Code itself gets no admin-console settings, because the desktop app reads the relevant keys on its own, from either the admin console or the Claude Code MDM policy or managed settings file on the machine. To stop Claude from using its tools on pages there, set `browserExternalPageTools` to `"disabled"`. To turn that browser off, set `disableBrowserExternalNavigation` to the JSON boolean `true`, since the string `"true"` is ignored.